`CLAUDE_CONFIG_DIR` and `CLAUDE_CODE_TMPDIR` choose where Claude Code stores or writes its own files, and the `env` key in project or local settings can't set them. The same holds for operating-system directory variables such as `HOME`, `TMPDIR`, `TMP`, `TEMP`, and the `XDG_*` family. Windows variables that pick programs and machine-wide configuration for processes Claude Code starts are also blocked there, such as `SystemRoot`, `ComSpec`, `ProgramData`, `LOCALAPPDATA`, `PATHEXT`, `PSModulePath`, and the `ProgramFiles` family. Before v2.1.251, those files could set the file-location variables, except `HOME` and `XDG_CONFIG_HOME`.